# How Claude acts through tools

Tool use on Claude Platform begins with custom tools. A developer defines each one with three things: a name, a description and an input schema. Claude does not execute a custom tool. It asks to call the tool, and the developer's code runs it and returns the result.

Two features affect how multiple calls are organized. With parallel tool use, a single response from Claude can call several tools. Programmatic tool calling takes another route: Claude calls your tools from code running in the code execution container, which avoids a separate model round trip for every call.

Some tools already exist on MCP servers. The MCP connector links Claude to remote MCP servers so that it can call their tools, and the developer does not have to run an MCP client. A developer may still run one, for example to work with local servers, prompts or resources. For that case, the SDKs include client-side MCP helpers that convert between MCP types and Claude API types.

A further pair of tools gives Claude access to interfaces. The browser use tool lets it navigate, read and interact with webpages in your own browser environment. The computer use tool works at the level of a desktop environment, giving Claude screenshot, mouse and keyboard control. To attach either tool to a real environment, the Python and TypeScript SDKs provide the browser and computer use SDK toolsets. These are classes that connect the tool to a browser or desktop, and the developer supplies that browser or desktop.